Converse is the exception to watch when checking where Claude can take a new system instruction in the middle of `messages`. On Amazon Bedrock's `bedrock-runtime`, the capability works through InvokeModel and not through Converse. Otherwise it is stable across Amazon Bedrock, the Claude API, Claude Platform on AWS, Microsoft Foundry, and Claude Models on Google Cloud in both the Anthropic managed and Google managed forms. The capability, an appended `role: "system"` message on a supported model, goes by the name mid-conversation system messages.